Two days after a release, a site reliability engineer at a streaming service sees that a feature which worked last month has broken again. He would like a fix drafted and tested against the team's standards without starting from a blank editor. Cosmos by Harness, a software factory platform powered by Claude, offers a capability named "Findings back to fixes" for problems discovered after code ships. Its Claude Marketplace listing names three kinds of finding: a vulnerability, a failed test, and a regression like the engineer's, where something that used to work stops working. When one of these turns up, Cosmos prepares a correction. It then verifies that correction against the required checks, so the engineer's broken feature would get a prepared fix that has been run against them.